**Decision guide: getting Claude Code analytics out of a dashboard and into code**

Two APIs return Claude Code usage data, and the right one depends on how the organization accesses Claude.

**Enterprise plan: the Claude Enterprise Analytics API.** It returns per-user engagement, usage and cost reports for the organization across Claude surfaces, Claude Code among them. Only a Primary Owner sets it up:

1. Open **Organization settings > API** at claude.ai/admin-settings/api-access.
2. Turn on the **Analytics API** toggle.
3. Create a key with the `read:analytics` scope.

**Teams plan: no Enterprise Analytics API.** The API isn't offered on Teams. Admins and Owners can still view the dashboard at claude.ai/analytics/claude-code, which includes a CSV download of contribution data when contribution metrics (public beta) are enabled.

**API customers on the Claude Console: the Claude Code Analytics API.** It supplies daily per-user Claude Code metrics and is called with an Admin API key.

| Organization | API | Credential | What it returns |
| - | - | - | - |
| Enterprise plan | Claude Enterprise Analytics API | Key with `read:analytics` | Per-user engagement, usage and cost reports across Claude surfaces |
| Teams plan | Enterprise API not available | Not applicable | Not applicable |
| Claude Console | Claude Code Analytics API | Admin API key | Daily per-user Claude Code metrics |

A Console customer who only needs to look at the numbers can skip the API. The Console's Claude Code dashboard is at platform.claude.com/claude-code, and five roles can open it: Developer, Billing, Admin, Owner and Primary Owner.